Getting help with requests that fail on the `bedrock-mantle` endpoint starts on the AWS side. Users of Claude in Amazon Bedrock contact their AWS account team or AWS Support. The message should state the AWS account ID and, for any API responses that failed, the identifier called `request-id`.